Traffic separation has a different method and deadline for each kind of use. Where only the company's team uses Claude (**Internal use**), it's done with workspaces within 2 weeks. Where outsiders use the product (**Customer use**), it's done with user profiles before customers are served. A company may also be asked to commit to phishing-resistant multi-factor authentication, a response to Anthropic's alerts within 48 hours, and a report back within 7 days. The Verification Portal can request these confirmations ahead of accepting the Enterprise Frontier Safeguards (beta) terms on Claude Platform.